The Deployments API is the part of the Claude API that creates and manages scheduled deployments, a beta feature of Claude Managed Agents. A scheduled deployment ties an agent to a recurring cron schedule, and the agent then starts its own sessions autonomously at those times. The result is an agent that completes tasks on a predictable cadence, such as a weekly compliance scan. Besides creating and managing deployments, the Deployments API lets you inspect a deployment's run history.